**Troubleshooting: approval prompts and load errors for connectors on Claude Enterprise plans**

These entries concern members whose role is "Custom," so that custom roles govern their connector access. The *effective ceiling* is the stricter of the organization-wide tool policy and the member's highest role grant for a tool.

**Symptom: a tool shows a lock icon, and "Always allow" is missing from the approval menu.**
The tool is capped at "Always ask." It isn't broken. It runs, but Claude asks before each call in chats and in tasks the member starts, and the menu contains just "Needs approval" and "Blocked." Two common configurations lead here. In the first, the organization-wide policy is "Always allow" while the member's best role grant is "Always ask." In the second, a role grants "Always allow" but the policy is "Always ask." Raising the role grant fixes the first case and does nothing for the second, because a role can't widen access past the policy. Check the policy under Organization settings > Connectors and the grants on the role editor's Connectors tab.

**Symptom: in Claude Cowork, "Allow for all tasks" is grayed out for a tool that writes data.**
The Cowork organization setting Allow "Always allow" for connector tools is off. Write-capable tools remain usable in this state, with the member approving every task. Changing role grants won't remove the approvals, since this setting is a separate gate.

**Symptom: a banner says connectors couldn't load.**
Connector permissions were briefly unavailable, and the banner includes a retry. During such an interruption access fails toward denying and never toward granting, so a blocked tool doesn't reach the connected service while permissions are missing.